**Is the browser sign-in in Anthropic's `ant` CLI universal, or are there platforms where it's the wrong tool?**

It isn't universal. `ant auth login`, the browser flow that saves an OAuth profile for the `ant` command-line client, doesn't apply on two cloud platforms: Claude Platform on AWS and Claude Models on Google Cloud (Anthropic managed). Each has its own settings. For AWS (`ant` 1.42.0 or later, newer for `ant apply`), set `AWS_REGION` and `ANTHROPIC_AWS_WORKSPACE_ID`, or pass `--aws-region` and `--aws-workspace-id`. For Google Cloud, set `ANTHROPIC_GOOGLE_CLOUD_PROJECT` and `ANTHROPIC_GOOGLE_CLOUD_WORKSPACE_ID`, or pass `--google-cloud-project` and `--google-cloud-workspace-id`.

On both platforms, other credentials can outrank these settings. An exported `ANTHROPIC_API_KEY`, for example, comes earlier in the CLI's credential order than either cloud. Run `ant auth status` to see which source won.